Anthropic managed, Legacy ZDR, and Enterprise Frontier Safeguards (EFS) are the three ways Claude safety data can be handled, and each treats Sealed Safety Data (encrypted prompts, responses, and model reasoning) in its own way. Anthropic managed is the default and keeps it in Anthropic-managed storage. Legacy ZDR, short for Legacy Zero Data Retention, does not retain it. EFS, a ZDR option that is in beta for eligible organizations, stores it in your bucket inside your own cloud account.